"Can we delete the slow job that lists everything, now that incremental sync works?" asks a developer at a car-rental chain that copies its Claude Enterprise cloud sessions into a reporting database.

The slow job stays. On the Compliance API remote session list (`GET /v1/compliance/apps/sessions/remote`), polling with `order_by=updated_at` depends on full listings in the default order (`order_by=created_at`) at three moments: once before the first poll, once after a break longer than 30 days, and from time to time afterward.

The periodic listing covers what polling can't see. A status change, such as a move to `archived`, doesn't advance `updated_at`, and neither does a deletion. In rare cases a session's activity time is recorded late or never, and the poll skips that activity without any error. Fetching a transcript from `GET /v1/compliance/apps/sessions/remote/{session_id}/messages` doesn't rely on that time.